**Connecting late to a subagent's live feed**

A monitoring tool that attaches to a subagent halfway through its task misses the events from before it connected, because Claude Managed Agents (beta) thread streams send nothing retroactively. The earlier events have to come from listing that thread's events, which returns the full history. For the live part, the session-wide feed at `/v1/sessions/{session_id}/events/stream` is the primary thread and not the subagent's own feed. The subagent's session thread has a separate endpoint: `/v1/sessions/{session_id}/threads/{thread_id}/stream`.